**Q: We have two scripts for our Claude API email drafter. One calls the model and grades; the other sends the same prompts later and saves the conversations for reading. Same inputs, so that's equivalent for hill-climbing, right?**

It is not equivalent. In an eval used for hill-climbing (iterating on an app against a fixed eval), the transcript and the score for a case must come from the same model call. Your second script produces a separate sample, so the conversation you read is not the one that was graded, and you could end up diagnosing a failure from an output that never received that score. Change the grading script so that it saves the full transcript from the very call it grades, along with `model`, `usage` and the grade dict.